**Q: We're a registered charity outside the United States, so we have no 501(c)(3) status. I assume that shuts us out of Anthropic's nonprofit pricing for Claude?**

That assumption is mistaken. Pricing under Claude for Nonprofits is open to registered 501(c)(3) organizations and also to their international equivalents, so an organization registered abroad with equivalent status falls within the eligible group. K-12 schools qualify as well, whether they are public or private. Eligible organizations still go through verification: Team plan customers verify through Anthropic's partner Goodstack, and Enterprise customers are verified by Anthropic's nonprofit sales team during the sales process.